**Q: Can my Windows app get the actual pixels of someone's screen share in a Zoom meeting, or only their camera?**

It can get the screen share. According to the screen share raw data capture example in the partner-built Zoom plugin, part of Anthropic's knowledge-work-plugins GitHub repository, the Zoom Meeting SDK for Windows lets an app receive raw screen share data from participants who are sharing their screen. The data arrives as YUV420 frames, each made of a Y (luminance) plane and U and V (chrominance) planes. Your app receives each frame in a C++ callback, where it can process the frame, for example to display, encode or analyze it.